Prepaid usage credits change how the organization ceiling works in Claude Enterprise. For an organization that prepays, the ceiling, meaning the total it can draw, is its remaining prepaid credit. When that balance reaches zero, usage pauses across the entire organization until credits are added. For this reason the budget owner should be involved in every change to the ceiling.